**Messages API: is `search_result` only legal inside a `tool_result`?**

No, the Messages API accepts it in two positions. A `search_result` block, which carries your own content with a source and title for Claude to cite, can go inside a tool result or directly in a user message's content. Here is the direct form, with no tool involved:

```json
{
  "role": "user",
  "content": [
    {
      "type": "search_result",
      "source": "https://example.com/article",
      "title": "Article Title",
      "content": [{"type": "text", "text": "The actual content of the search result..."}],
      "citations": {"enabled": true}
    }
  ]
}
```

The tool-results-only restriction belongs to Managed Agents, a different Claude Platform product, and it doesn't apply to the Messages API.